An aquarium's exhibit-signage agent went silent the day its model traffic moved behind a shared relay. The address is right and the credential is right. The relay's owners mention that it currently rejects calls asking for the answer in increments, and that they might be able to allow them.

This explains the outage. With streaming on, a self-hosted Claude Managed Agents server fails every turn, however short, when its model gateway refuses streamed calls.

The developer should ask the owners to accept streamed calls. Turning streaming off is meant for gateways that can't be made to accept them, and it takes three steps: match the read timeouts of the gateway and its proxies to `limits.model_call_timeout` (default 20 minutes), move to the `gateway` provider after removing settings it doesn't accept, such as `inference.model_fallback`, and finally set `inference.gateway.streaming` to `false` and apply the change.